Bash sandboxing in Claude Code, turned on with `/sandbox`, can be adjusted afterward: you can allow the folders, websites, and programs your work needs. By default, sandboxed shell commands can write to the folder you started Claude Code in and to a temporary folder that Claude Code creates, and writes elsewhere can fail. Claude Code can also ask before a command connects to a website or server you haven't allowed. The "Set up Bash sandboxing" guide shows how to make these allowances. The sandbox runs on macOS, Linux, and WSL2 and isn't a security boundary.